**Watching a classifier's answers before they count**

A newly written custom classifier shouldn't change who approves a pull request until its answers have earned trust. Claude Approvals (public beta for Team and Enterprise plans) offers a way to run it on real pull requests with no effect on the outcome. The runs are still billed. Open the root `.claude/approvals.yml` and find a rule that meets two conditions: it has a `verdict`, and its `paths` cover the files to be judged. Listing the classifier under that rule's `advisory` key turns on this observe-only behavior.